A nurse manager has been told to keep patient details out of the desktop assistant's coding and long-task sessions. She figures that a quick question typed into the box on the opening screen is only a chat, so she is about to paste in a discharge note.

She should leave the note out. Her hospital runs Claude Desktop on third-party (3P), which routes inference through a provider the organization configures, and that provider is Microsoft Foundry. Unified Claude, which combines chats and longer tasks into one experience, is on by default. For each message sent from the home screen, it starts a task, and a task is a Cowork session.

Cowork through Microsoft Foundry isn't a HIPAA Eligible Service, even with the HIPAA configuration enabled. Protected health information (PHI) must therefore stay out of home screen messages, just as it stays out of other Cowork and Code sessions using Microsoft Foundry.